Assigning the `admin` value to a Claude Platform service account's `organization_role` takes either the Claude Console or an interactive token obtained through a user's own sign-in. An automated workload that authenticates through Workload Identity Federation (WIF) can't do it, even when resending `admin` for an account that holds the role already. Nor can such a workload invite, change or remove admins of the organization. Both limits come with using a federated token, which acts as a service account.